**Q: What commands does the Code Modernization progress pane have?**

The early-access live progress pane of the Code Modernization plugin for Claude Code, which sits beside the transcript, has three commands. They are typed bare, meaning without the `/code-modernization:` prefix that commands such as `/code-modernization:modernize` carry:

```
/modernize-panel
/modernize-review-pane
/modernize-sign
```

`/modernize-panel` shows or hides the pane. `/modernize-review-pane` reviews the flagged rule cards in it. `/modernize-sign` fills in the plan's approval block. The pane itself needs Claude Code's early-access function hooks, which you enable by starting with `CLAUDE_CODE_ENABLE_FUNCTION_HOOKS=1 claude`; without the flag nothing changes.